Driving between job sites, an HVAC technician named Curtis notices that his local-conditions widget still describes the town he left. Claude for iOS made the widget in a chat, and it uses his location.

The setting he needs is "Update when you move," which updates a custom Claude widget as he travels. When he turns it on, iOS asks to always allow location, and the widget can then access his location in the background.

The setting applies only to that widget. In Claude app versions before 1.261218, it applies to all of his location widgets, so on an older version his other ones would be affected too. Curtis can change the permission at any time in iOS Settings. Custom widgets are in beta on the Pro, Max, and Ultra plans.